`strategic-brief`, a slash command in the chief of staff agent example of Anthropic's claude-cookbooks repository, prescribes a brief with five sections. In order, they are Executive Summary, Financial Analysis, Talent Perspective, Strategic Recommendation and Alternative Options. The prompt of this Claude Agent SDK example closes with an instruction to Claude about how the finished brief should be presented:

```markdown
Format for board-level presentation with clear sections and data-driven insights.
```